To find out which managed marketplaces receive no automatic updates, and why, a Claude Code user on 2.1.329 can run `/status` and read the "Marketplace auto-update" row. For a remote HTTP MCP server that refuses to connect, its JSON-RPC error message can be read on that server's page in `/mcp`, under "Server message". Version 2.1.329 is the release that added both rows.